Five traffic rules vanished within the same minute, and Noor, who leads a developer tooling team, doubts that anyone removed them one by one. She wants to know what took them down together.

The `ccr_agent_proxy_rule_deleted` activity in the Claude Compliance API (`GET /v1/compliance/activities`) identifies two such side effects. Agent proxy rules decide what happens to a session's matching outbound requests, and each belongs to a profile. When `deleted_with_profile` is true, the rule went away as part of deleting the whole profile, which `profile_id` names. When `cascade_trigger_credential_id` is set, a cascading DeleteAgentProxyCredential removed the rule because it referenced the deleted credential through inject_credential.

At most one of the two fields is set on any entry, so Noor can sort her five deletions into profile removals and credential removals without overlap, and set aside any entry with neither.